# Decision guide: which Claude Code prompt to send before a large change

Claude Code can be asked to investigate, plan or specify before it edits. The right prompt depends on what you don't yet know. The examples come from the Claude Code prompt library, so adapt their names to your project.

**You haven't settled what to build.** Ask to be interviewed, and name the file that should hold the outcome:

```
I want to build per-workspace rate limits. interview me about implementation, UX, edge cases, and tradeoffs until we have covered everything, then write the spec to SPEC.md
```

**You know the feature but not its size.** Scope it with `which files would I need to touch to add a dark mode toggle to settings?`.

**You want to remove something.** Check the consequences using `what would break if I deleted the retryWithBackoff helper?`. If the reason the code exists is unclear, ask Claude Code to look through that file's commit history and summarize how it evolved and why.

**You want to see the approach before any code moves.** Request a plan for the multi-file change and finish with an instruction such as `list the files you would change, but don't edit anything yet`.

**The same change repeats across the codebase.** Put discovery ahead of editing within a single prompt:

```
migrate everything from the old logging API to the structured logger: identify every place that needs to change, then make the changes
```

This differs from the planning prompt because it does ask for the edits. A copy update has the same structure and adds exclusions:

```
find every place we say "Sign up free" or a close variant, show me each one in context, then update them all to "Start free trial". leave tests and the changelog alone
```